**How many organization members fit on one page in the Claude API**

Twenty items per page is the default size when the Claude API lists an organization's members and the request states no size. A caller can choose any page size from 1 up to 1000, with 1000 as the largest value allowed. The setting that controls this is the `limit` query parameter of the List Users endpoint, `GET /v1/organizations/users`. Requesting the largest page looks like this:

```bash
curl "https://api.anthropic.com/v1/organizations/users?limit=1000" \
    -H 'anthropic-version: 2026-10-21' \
    -H "Authorization: Bearer $ANTHROPIC_API_KEY"
```